For solo and small-firm users with no hierarchy, the cold-start-interview skill of the employment-legal plugin in Anthropic's claude-for-legal repository tells Claude to skip or reframe escalation-chain questions. In place of "who approves above your threshold," Claude asks "when do you call in outside counsel or a colleague for a second opinion." Escalation in the practice profile then maps to "consult" rather than "route for approval." The final escalation table contains no internal tiers above the user and lists outside counsel, an insurer, or "no further escalation".